**Client-side fallback middleware: tokenless refusals before any output**

The client-side refusal fallback middleware (beta), which retries refused Claude requests on listed models, differs by language in one streaming case: a refusal that has no fallback credit token and arrives before any output. The Python, Go, and PHP SDKs retry it on a fallback model. The TypeScript, C#, Java, and Ruby SDKs return it to your code.